A screenplay-breakdown tool, which lists the props and locations in each scene, has been pinned to `claude-opus-4-6` since launch. The team now wants replies that match a JSON file describing a scene. Must they upgrade first, and could they try a Sonnet model?

Structured outputs with a raw JSON schema, where a plain schema goes in `output_config.format` and Claude's response follows it, already cover that model. The supported Opus models are `claude-opus-5-6`, `claude-opus-5-5`, `claude-opus-5`, `claude-opus-4-8`, `claude-opus-4-7`, `claude-opus-4-6` and `claude-opus-4-5-20251101`. On the Sonnet side, support covers `claude-sonnet-5-6`, `claude-sonnet-5-5`, `claude-sonnet-5` and `claude-sonnet-4-6`.

The tool can stay on `claude-opus-4-6` and add the schema, or set `model` to one of the four Sonnet IDs. The feature is stable, and several Haiku, Fable and Mythos models support it too.